# Decision Guide: Interactive Sessions or a Scheduled Deployment in Claude Managed Agents

What starts the work determines which code a Claude Managed Agents integration needs. A session is one run of an agent, and a deployment starts sessions on a schedule.

**When application code sends each kickoff,** use a session loop. Test external dependencies first if the job has any. `sessions.create()` catches only some of them: it returns 400 when `limited` networking blocks an MCP server host of the agent. Bad credentials, and blocked hosts reached solely from the sandbox at run time, surface on first use. A short probe turn that confirms access, lists one or two items and holds off on the task exposes them cheaply.

**When a schedule starts the work,** three further choices follow.

*Which kickoff form?* In `deployments/<name>.md`, a Markdown body becomes a `user.message`. An Outcome kickoff goes in frontmatter as `initial_events` with an empty body. Pick one. The frontmatter also carries `schedule`, `async_tools` and the other create-body fields. Agent and environment are named by path, or by `env_...` ID for a reused environment.

*Which client?* Deployments are newer than other Managed Agents features. Run `ant beta:deployments --help`, or `hasattr(client.beta, "deployments")` in Python, before using `client.beta.deployments` or `client.beta.deployment_runs`. Without them, call `POST /v1/deployments` directly with the beta header `managed-agents-2026-04-01`.

*Who answers permission prompts?* With no stream attached, a call marked `evaluated_permission: ask` hangs indefinitely. Register a `session.status_idled` webhook URL in Console, and have its handler list events and send `user.tool_confirmation`, denying when no rule exists. Async tools can mean the webhook never arrives, so also poll the events of `running` sessions on a timer, answering each call a single time.